Personal Finance in Claude gives Claude a defined view of the accounts a user chooses to connect, and of no others. For those accounts, Claude sees the bank's name and each account's name, type, and last four digits. It also sees balances, credit limits, and up to two years of transactions.